CONDITIONAL pending an AI impact assessment, abbreviated AIA, is the classification an AI use case receives when the team's registry contains nothing that matches it. Alongside that default, the user gets a preliminary read on risk and a next step, scripted as: "run the impact assessment, and I'll add the use case to the registry once classification is settled." These are the no-match instructions given to Claude in the registry lookup step of use-case-triage, a skill in the ai-governance-legal plugin of Anthropic's claude-for-legal repository.